Budget season has arrived, and the head of security at a manufacturing group is asking for money to put controls around AI agents. The finance director proposes holding off until something goes wrong, since nothing has so far.

Anthropic's guide "Zero Trust for AI Agents" addresses security leaders with three points that bear on this exchange. The compliance deadlines are real, the threat landscape is moving, and "retrofitting controls after an incident costs more than building them now." The third point answers the finance director on his own terms, because it is a claim about cost: in the guide's view, adding controls after an incident is the more expensive route. The guide also says that its framework gives a security team a concrete starting point, so the head of security can attach it to the request as the basis for the work.